**Q: We're switching fallback off for some users mid-conversation. Is removing the `fallbacks` field and the beta all it takes?**

Removing the field is fine, but check the history before dropping the beta. The Claude API accepts a `fallback` block, the content block that records a handover from a model that refused to another model, only when the request carries a `server-side-fallback` beta such as `server-side-fallback-2026-07-01`. The requirement comes from the block's presence in the messages, so it holds even when `fallbacks` isn't set.

For any conversation in which a model already handed over, keep sending the beta header value. The `fallback` block itself should stay where it appeared, since the API uses its position to validate the thinking around it.